Severity counts from Claude's Code Review can be out of date after PR Steward, which can push fixes for Important findings, pushes to a GitHub pull request. The numbers on the `Claude Code Review` check run are then a copy from the last review: already-fixed findings may still be counted, and problems in the skipped commits aren't counted at all. A fresh `@claude review` comment brings them up to date. A CI script that must see those commits reviewed before merging should fail whenever the check run title reads `Code review skipped: PR Steward's own push`.